Caching rates and Claude API rate limit usage both shift as an application's traffic changes, and monitoring them over time shows those shifts. Anthropic added a view for this purpose to the Console on September 5, 2025. Found on the Usage page, the view is called rate limit charts, and it displayed both kinds of data.